For guidance on prompting Claude in production, Anthropic pairs its own practical advice with the views of two customer teams. Solve Intelligence and Blitzy, which both run Claude in their products, describe how they think about prompting strategy at scale. Anthropic's guidance and the two teams' approaches appear together in the on-demand webinar "Building Products on Claude Opus 4.7."